In the initiating-coverage skill from Anthropic's financial-services repository, the Task 3 valuation workflow turns the discounted cash flow (DCF) equity value into a per-share figure by dividing it by diluted shares outstanding. It then sets that price per share against the current stock price to obtain the implied upside. The repository states that such outputs are drafts for review by a qualified professional and are not investment advice.